**Getting a prompt before Claude calls a connector tool**

You might notice Claude using a connector tool unprompted even though you marked it as **Needs approval**. This can happen whenever Claude Code runs in auto mode, where a classifier model reviews actions instead of you. For cloud sessions that you start, you can have Claude ask before using the tool. Open your connector settings at https://claude.ai/customize/connectors and, if the choice is available, switch that tool to **Always ask**.